**Where `${CLAUDE_PLUGIN_ROOT}` can appear**

`${CLAUDE_PLUGIN_ROOT}`, the portable path variable for Claude Code plugins, has three places of use in the path resolution rules of Anthropic's plugin-structure skill. The first is manifest JSON fields for hooks and MCP servers:

```json
"command": "${CLAUDE_PLUGIN_ROOT}/scripts/tool.sh"
```

The second is component files, meaning commands, agents and skills. The third is executed scripts, which receive it as an environment variable:

```bash
source "${CLAUDE_PLUGIN_ROOT}/lib/common.sh"
```